**Q: In Anthropic's lesson differentiation skill for teachers, does Claude go straight to picking supports for struggling elementary readers, or is there a step before that?**

There is a step before that. The ELA reference in the `k12-lesson-differentiation` skill, which adapts a lesson into below, at and above proficiency-level versions, includes rule R3.5, a foundational literacy prerequisite check. It applies to grades K–5 only. Before selecting any scaffolds (supports that help a student reach the grade-level task), Claude is told to determine the below-level student's likely barrier. The barrier may be a decoding/fluency gap, or it may be a comprehension/vocabulary gap. The check has to come first because the two kinds of gap require different responses.